# How to run a first query with the Claude Agent SDK for Python

**1. Check the interpreter and install.** The Claude Agent SDK for Python needs Python 3.10 or later. The package name uses hyphens, while the import name, `claude_agent_sdk`, uses underscores.

```bash
pip install claude-agent-sdk
```

**2. Skip the CLI installation.** The Claude Code CLI ships inside the package, and the SDK uses that bundled copy by default. Anyone who prefers a system-wide installation or a specific version can install Claude Code separately with `curl -fsSL https://claude.ai/install.sh | bash`, or name an executable with `ClaudeAgentOptions(cli_path="/path/to/claude")`.

**3. Send a prompt.** The function `query()` is an async function for querying Claude Code. It returns an `AsyncIterator` of response messages, so it is consumed with `async for` inside an async function, which `anyio.run` then starts:

```python
import anyio
from claude_agent_sdk import query

async def main():
    async for message in query(prompt="What is 2 + 2?"):
        print(message)

anyio.run(main)
```

**4. Narrow the output to text.** The script above prints each message object whole. Printing only what Claude wrote takes two type checks: one that keeps messages of type `AssistantMessage`, and one that keeps the `TextBlock` items in `message.content`. Both classes are imported from `claude_agent_sdk`.

```python
import anyio
from claude_agent_sdk import query, AssistantMessage, TextBlock

async def main():
    async for message in query(prompt="Hello Claude"):
        if isinstance(message, AssistantMessage):
            for block in message.content:
                if isinstance(block, TextBlock):
                    print(block.text)

anyio.run(main)
```